**How to get a plant's export folder confirmed during Claude for Manufacturing setup**

Step 3 of the `onboarding` skill in the Claude for Manufacturing plugin builds the data foundation. That foundation is not a connection to the MES. It is a folder where the plant's existing scheduled exports already land. The skill directs Claude through the following procedure.

1. List the files in the folder and infer what each one is from its headers.
2. Put the files to the user one at a time and get a confirmation for each. The inference alone is never accepted, because a wrongly identified file will be joined, which makes it worse than an unidentified one.
3. Avoid a single table of every file with "confirm or correct each line". Such a table draws one "looks fine", which confirms none of them.
4. Record an identity only after that file is confirmed. The others stay inferred, are marked unconfirmed and go on the gaps list. If the user asks to confirm the remainder in one go, show the remaining list and take that yes.
5. Record the refresh cadence and coverage window of each file.
6. When the exports do not exist yet, or any one expected source is absent, write an export request specification for that source in the same run instead of only listing a gap. It states exact fields with types and units, format, naming, landing path, cadence, window and late-record handling. Details are in `reference/interview.md`.
7. Accept a file dragged into the conversation as a valid first-run source. Confirm it like any other file and record its cadence as "manual, not scheduled".

The last case needs a plain explanation to the user: scheduled skills such as `morning-plant-pulse` need a scheduled export or a live connector, and the export request specification is the path from manual to scheduled.